The owner of a small homeware chain is preparing for a meeting with a lender and wants to show where her shops stand among competing retailers. She plans a four-quadrant chart, known as a 2x2 matrix, and needs a measure for the horizontal side and another for the vertical side.

For Consumer/Retail companies, two common axis pairs appear in the Frameworks Reference, a file in the competitive-analysis skill of the Market Researcher plugin, which Anthropic publishes in its anthropics/financial-services repository on GitHub. One pair is price point × product range. The other is online × offline presence.

If her argument is about what she charges and how much she stocks, price point and product range give her the axes. If it is about selling through a website compared with selling in physical shops, she can plot each retailer by its online presence and its offline presence.